The day before a rollout, Oleg worries about a template on his Model Context Protocol (MCP) server. It fills a document ID into a long block of instructions, and he can't tell from reading the code whether the final text comes out as intended. His plan was to release it and wait for complaints.

The MCP Inspector is the tool for testing MCP prompts, the pre-built instruction templates on a server, before they are deployed. It displays exactly which messages will be sent to Claude, and it shows how variables are interpolated into the prompt template. Oleg can try his prompt in the Inspector, read the resulting messages and confirm that the ID lands in the right place. That check lets him verify the prompt before users start relying on it.